Raw data where a chart should be, or a timeout, are two problems you may meet when asking Claude about your organization's usage. Allow for some waiting first, since large organizations can see queries run as long as two minutes in analytics chat, an Enterprise plan feature. When the same query keeps failing, there are two remedies: narrow the date range, or send support a screenshot of the result.